Carlos wrote a tool for his Python MCP server that swaps one piece of text in a document for another. The call reports success, but he wants to see for himself that the document changed.

The MCP Inspector in the Python MCP SDK, started with `mcp dev mcp_server.py`, lets him pair the edit with a read. He switches to his `edit_document` tool and fills in its three fields: `doc_id` for the document ID, `old_str` for the text to replace and `new_str` for the new text. For example, he enters deposition.md, "This" and "A report".

He runs the tool to see if it succeeds, using "Execute Tool" in version 2 or "Run Tool" in version 1. Then he runs the read tool, `read_doc_contents`, on the same document again to verify that the change was applied.